**Q: Does timing matter when deploying a plugin list change to a Claude Tag Bundle?**

It can. A Claude Tag Bundle loads plugins into Claude's sessions in the Slack channels and workspaces it's attached to, and updating its plugin list can interrupt work there. An update can end a session that's running in a channel that uses the Bundle and start a new session in its place.

If people rely on Claude in those channels during busy hours, pick a quieter time for the update or tell them beforehand. Since each update sends the Bundle's whole list, several additions and removals can go in one request. This applies to the Claude Tag API, a beta available only to Claude Enterprise organizations.